**From HTTP status to credential error code in Claude Tag**

When a change to a Claude Tag Bundle's credentials fails, the HTTP status narrows down which credential error code to expect. Status `400` covers every credential error except three. Status `409` belongs to two of those, `credential_already_exists` and `credential_host_in_use`. Status `503` goes with the third, which means that the API couldn't confirm it added the credential: `create_outcome_unknown`. These mappings apply to the Claude Tag API, which is in beta and offered only to Claude Enterprise organizations.